**Created, listed, and not yet connected**

Nothing reaches your private MCP servers just because an entry now shows in the Claude Console's tunnel list. Connectivity begins when the stack in your network dials in using the tunnel token and a CA certificate has been registered. Keep the count in mind too, as an organization may have no more than 10 active at once. Both rules belong to MCP tunnels, a research preview feature of Claude Platform.